**Twenty pixels, a ten-pixel gap, then the label**

Reading across a default button in the Claude Platform OAuth beta, a 20-by-20-pixel mark comes first, then 10 pixels of space, then words such as "Continue with Claude". Those figures assume 14-pixel text and a page root font size of 16 pixels. The spacing comes from this line in `.claude-button`:

```css
gap: calc(10em / 14);
```

Switching between the light and dark variants leaves the mark's `#D97757` fill untouched, and `claude-logo.svg` uses that value too. The mark is the Claude logo.